**Q: When does it make sense to bill with customers' tokens in Linked billing rather than our own service account credential?**

Two situations call for it in this Claude Platform beta. The first is when code that you don't fully control calls Claude for a customer, such as an agent in a sandbox. A customer's access token can bill only that one customer. The second is a design choice: you want every billed request to use the customer's own access token. In either case, turn on **Offline access** on the app's **Permissions** tab so you can ask for refresh tokens, since access tokens expire within 1 hour. Otherwise, leave it off.